Lena, a marketing coordinator, keeps a project in Claude Desktop with two folders attached: one on the team's work directory and one in her personal downloads. After an app update, her chats could still read the first folder but no longer the second.

The likely cause is `allowedWorkspaceFolders`, a managed configuration key through which her administrator lists permitted folders. Claude Desktop v2.19675.1 (2026-10-05) changed the key so that, when it is set, it also limited which of a project's folders a chat can read: only folders located inside a listed folder remain readable.

Lena can place the material in a project folder that sits inside one of the listed folders, or ask her administrator to add a folder to the list that contains it. This limit on chats applies only when the key is set.